**Reading the function name and arguments out of a response**

To run the function that Claude asked for, an application on the Messages API needs to know which tool was called and with what values. Both are in the assistant message's `content` array. The first item may be prose, so the code should look for the item whose `type` is `tool_use` and read its `name`, `input` and `id`.

```json
{
  "role": "assistant",
  "content": [
    {
      "type": "text",
      "text": "I'll help you check the current weather and time in San Francisco."
    },
    {
      "type": "tool_use",
      "id": "toolu_01A09q90qw90lq917835lq9",
      "name": "get_weather",
      "input": { "location": "San Francisco, CA" }
    }
  ]
}
```